**Two location questions on an architecture diagram**

An engineer is documenting a recipe recommendation service built on the Claude API. Her diagram has a single box labeled "region" for Claude, and a reviewer asks whether that means the place where the model runs or the place where data is kept. She had assumed one setting covered both.

Data residency on Claude Platform separates the two questions and gives each its own control. Inference geo controls where model inference runs, meaning where the model processes a request. Workspace geo controls where data is stored at rest.

She can split the box in two and label each part with the matching control. When the goal concerns processing location, inference geo is the one to look at. When it concerns stored data, the relevant control is workspace geo.